# Questions and Answers on AI Diligence Statements

**I used Claude on a report. What is an AI diligence statement, and what goes in it?**
It is a transparent account of the role AI had in your work, together with your commitment to be responsible for the final output. It functions like a "methods section" for the collaboration: it covers the AI's contribution, your own contribution, and the way you verified the result.

**Can I just write "an AI assistant"?**
Naming the model or platform is better. "Claude" gives the reader more information than "an AI assistant" does.

**What if several tools were involved?**
Say so in the statement. A reader should be able to tell that more than one tool took part.

**Do I have to use Claude to draft the statement?**
No. Any AI tool can help you draft a statement for a project in which AI played a role.

**How long does drafting take, and what should I prepare?**
Expect about 10 minutes. The process works best when you arrive with specifics about the project and about how you reviewed the AI's output, such as the tasks you assigned and the checks you ran.

**Disclosing AI use feels uncomfortable on my team. Does that matter?**
It does, because transparency is key to an organization becoming fluent with AI. A workplace where admitting to AI use feels scary is unlikely to offer the conditions for transformation. When disclosure seems risky, people either stop using AI or stop being honest about it, and both outcomes are worse than transparent use.